**Why the interns can manage the other team's resources**

At a museum audio-guide company, the narration team and the translation team each have their own workspace on Claude Models on Google Cloud (Anthropic managed), both inside one Google Cloud project. Interns were granted access for translation work, and they turn out to be able to manage the narration team's resources as well.

This is how access works on that platform. A request selects its workspace through the base URL, but permissions come from identity and access management (IAM) roles granted on the Google Cloud project. A role granted there applies to every workspace the project contains. Workspaces within the project keep each team's resources apart, and they place no limit on who can read, use, or manage them. To keep the interns away from the narration resources, the company has to hold those resources in a separate project.